**Our approval handler for Claude Managed Agents fires on `session.status_idle`. Since we started using async tools, some approvals never get prompted. Why?**

The handler depends on an event that async tools don't guarantee. Ordinarily, when a tool call evaluates to `ask` (meaning your client must allow or deny it), the whole session goes idle while it waits. With async tools, only that one call waits for confirmation, and the session's idle event might not come at all.

Trigger the approval from the tool-use event instead. Watch for `agent.tool_use`, `agent.mcp_tool_use` or `agent.custom_tool_use` with `evaluated_permission === 'ask'`, and send `user.tool_confirmation` in response, whether or not a `session.status_idle` event follows.